**On `/v1/chat/completions` streams I was searching for the string `linked_organization_billing_unavailable` and never found it. How do I detect a billing cutoff there?**

That endpoint doesn't send the linked billing error codes, so the search won't match a code field. In Claude Platform OAuth linked billing (beta), a streamed `/v1/chat/completions` reply cut for this reason shows three signs:

- The HTTP status is `200`, because it was set before the cut.
- The last `data:` line holds an OpenAI error object with `billing_error` in `error.code`.
- No `[DONE]` follows that line.

Parse each `data:` line for an error object and match on `error.code`. Log the whole `error.message` and the `x-request-id` header, then ask the customer to buy credits or check their Claude account.